**Decision Guide: How Many Scaffolds Go on a Science Task?**

This guide follows the scaffold density cap in the science reference of Anthropic's `k12-lesson-differentiation` skill, which Claude applies when building below-level worksheets.

**1. Choose a primary scaffold first.** Acceptable options include:
- guiding or analysis questions that move from observation to connection to meaning: "What changed? What stayed the same? What do you think caused that?"
- a sentence support for CER (claim, evidence, reasoning) writing: "I claim ____. My evidence is ____. This supports my claim because ____."
- prior knowledge activation, asking how a concept the class already figured out might explain what students now see
- a partial model template for students to populate, never a finished diagram to label
- a guided data table with headers and units filled in, where students record observations and not the interpretation
- a structured observation sheet ("Draw what you see. Label any changes. Circle anything unexpected.")
- vocabulary support: a word bank or brief glossary with everyday-language definitions at the top of the task

**2. Does the support count toward the cap?**

| Type | Examples | Counts? |
|---|---|---|
| Embedded, printed on every problem or task | organizer, sentence support, hint text | Yes |
| Header-level feature | vocabulary box, CER frame at top of worksheet | No |
| Teacher-side tool | support stations on request, conferring prompts | No |

**3. Is a second embedded scaffold justified?** Only when it contributes a genuinely different mode. If it covers the same cognitive ground as the first, it is dropped.

**4. Check the total.** Embedded scaffolds are capped at 1–2 per task, and the cap is not to be exceeded.